**Q: Why is every figure in my S&P Global earnings preview clickable? Does that apply only to numbers?**

A: It applies to qualitative claims too. The strictly enforced Hyperlink Rule of the `earnings-preview-single` skill (S&P Global plugin, Anthropic's `anthropics/financial-services` repository) requires every claim, numeric or not, to be wrapped in an `<a href="#ref-N" class="data-ref">` link to its entry in the Appendix. Each unique claim gets a sequential reference ID: `ref-1`, `ref-2` and so on. The skill's example is:

```html
<a href="#ref-1" class="data-ref">$152.3B</a>
```

Writing `$152.3B` as plain text is not allowed. The links are styled subtly, in navy with no underline and a dotted underline on hover.